Gareth prefers to type policy values into his own admin tools, where he already edits settings for every other app at his engineering firm. For Claude Desktop on third-party inference, he wants those tools to know which settings exist, without values filled in.

Two options in the **Export** menu of Claude Desktop's in-app configuration window fit, and both are schema-only templates. The ADMX template (`.zip`) is for Intune or Group Policy, and Gareth enters the values in the management console. The Profile Manifest (`.plist`) is for a profile editor such as iMazing Profile Editor or ProfileCreator. He enters values in that editor to build the profile that his MDM (mobile device management) tool installs. Since neither template carries values, entering them remains his job.